**My Zoom Video SDK web app sends commands, but the other participants never get them. What should I check first?**

Check your setup order. The command channel carries custom messages between participants in the same session, and the Web command channel guide in the Zoom plugin (part of Anthropic's knowledge-work-plugins repository) lists two causes for commands that aren't received: `getCommandClient()` was not called after join, or the listeners were registered before join. Its fix is to join first, call `getCommandClient()` second, and register listeners last:

```javascript
await client.join(topic, jwt, userName);
const cmdClient = client.getCommandClient();
client.on('command-channel-status', (status) => { /* ... */ });
client.on('command-channel-message', (payload) => { /* ... */ });
```

The guide explains that the command channel subsystem is not active until a session has been joined.